`prev_page` fills a gap left by auto-pagination in the Claude SDKs, which only moves forward. To go back one page, read `prev_page` from the response and send its value as the `page` parameter in your own request:

```
GET /v1/sessions?page=<prev_page value>
```

Only `GET /v1/sessions`, in the beta Sessions API, returns this field. On the first page its value is `null`.